Claude Code shows one of two notices after it removes invisible Unicode characters from a prompt, and the notice tells you whether the cleaned prompt went out. With `Removed 3 invisible characters from your prompt`, check the input box: empty means the prompt was sent without those characters, while a prompt still sitting there wasn't sent and needs another Enter. With `Removed 3 invisible characters · review your prompt · enter to send`, nothing was sent. Read the cleaned text in the input box, then press Enter to send it as shown.